**Sending template text through an MCP Inspector load test**

An argument that contains its own double-brace template syntax reaches the server unchanged during an MCP Inspector load test. The Inspector replaces only its four placeholders, `{{seq}}`, `{{worker}}`, `{{uuid}}` and `{{rand:<min>-<max>}}`, and passes anything else in double braces through as written. Those four take effect only when the run uses `--load`. Within such a run they may sit in any string value among a call's arguments, whether it comes from a scenario step's `args` or `uri`, an args-file row, `--tool-args-json` or `--tool-arg`.